**Getting an agent's finished document out of the event log**

The final text of a file can be pulled from a Claude Managed Agents session's history (beta header `managed-agents-2026-04-01`), provided the agent always rewrote the entire file with the `write` tool. A system prompt can require that habit. Walk the log in Python with `client.beta.sessions.events.list(session.id, ...)`, select `agent.tool_use` events named `write` whose `file_path` input matches the target, and retain `ev.input["content"]` from the latest one. Replaying writes is the wrong approach when the agent revises with `edit` patches, so open the actual file for such agents.